"Why does my report cover only one brewery?" asks a developer at a beverage group whose five breweries each have a Claude Enterprise organization under one parent organization. She expected a single request to describe how all five measure up against Anthropic's recommended security controls.

Reporting across the organizations under a parent is what the Compliance API's Security posture results endpoint is for, but each call reads exactly one organization. Five breweries mean five calls, and her own code merges the responses into one table. Each control's identifier is the same for every organization, so it works as the join column.

The calls need a Compliance Access Key that holds `read:compliance_org_data` or `read:org_audit`, and the parent organization must have the Compliance API enabled. Each response shows results at the time of the request, without history.